**Creating or renaming a Claude Tag Bundle from Python**

Making a new Bundle, changing its name, or working with its credentials and domains calls for the Anthropic Python SDK release of 2026-12-22, version 2.25.0, which added all of those. Read-only repositories came eight days sooner, on 2026-12-14, with version 2.21.0. Both sets of additions concern the same resource, Claude Tag Bundles.